The Intuit Mailchimp plugin, according to its Claude marketplace listing, takes the business goals that a user provides and generates a data-backed omnichannel strategy from them. The output is described as including ready-to-use layouts, "not just the text." The listing also claims that the plugin goes "from business goals to omnichannel campaigns in seconds," that it ensures brand consistency, and that it saves hours of manual work.